**`read:org_audit` and `read:compliance_org_data` do not cover marketplace validation**

`read:org_audit` and `read:compliance_org_data` are not sufficient for the two marketplace validation endpoints of the Claude Enterprise Plugins API, `validate_repository` and `validate_archive`. A key limited to those scopes cannot call either endpoint; it needs `read:plugins` or `write:plugins`. For rate limiting, a validation is counted as a read. On top of that, each organization gets 10 validations a minute in total across both endpoints.